A log-cleanup agent for a small hosting company declares a shell tool named `Bash`. Its harness, the code that executes the model's tool calls, looks names up with an exact string match and aborts on anything unknown. One night the run ends because Claude Sonnet 5.5 asked for `bash`.

Claude Sonnet 5.5 occasionally calls a declared tool by a name that differs only in letter case. A harness doesn't have to treat that as fatal: it can accept the call when the match is unambiguous. In Python:

```python
def resolve_tool(name, declared_names):
    if name in declared_names:
        return name
    matches = [n for n in declared_names if n.lower() == name.lower()]
    return matches[0] if len(matches) == 1 else None
```

When no single tool matches, the other option is a `tool_result` with `is_error: true` stating the exact expected name.